`query()` in the Claude Agent SDK starts a separate `claude` CLI process when your code calls it. The SDK and that process communicate over stdio. In a containerized deployment, a request goes from the client to your app, and your app spawns the CLI subprocess inside the container. The subprocess then writes to local disk and calls api.anthropic.com over HTTPS.